**Q: Persistent 503 reading one flagged message, Safety Cases API, Claude Platform on AWS. Is this just an outage I should wait out?**

A single 503 calls for a later retry, but a repeating one needs more than waiting. If the workspace has a customer-managed key (CMEK), check that key first, following the CMEK troubleshooting steps.

Your platform adds another possibility. On Claude Platform on AWS, a message that was sent before the workspace started using its safety data bucket can keep returning 503, so compare the message's date with when the bucket came into use.

If the message stays unreadable, investigate it another way: look for its Transcript in the Case bucket, if the workspace has one, or use your own logs.